Claude Whiteboards lets a team brainstorm with Claude on one shared board. In Anthropic's Claude changelog, the entry announcing its general availability lists the product as Claude and the feature as Artifacts, so the changelog files Whiteboards under Artifacts. The board is a common space for the team, with the members and Claude all working on the same one.